**Why a chart version bump was rejected for a beta MCP tunnel**

An engineer proposed a small change: point the existing Argo CD Application for a Claude Enterprise MCP tunnel at chart 3. The tunnel's page in **Organization settings > Tunnels** showed the banner "This is a beta tunnel". The reviewer declined the change for these reasons.

*The tunnel has no in-place upgrade.* That banner marks a tunnel that must be replaced by a new one with a new domain. The engineer was thinking of tunnels on a `3.0.0-alpha` release, which are upgraded and retain their ID, domain and connectors, at the risk of cut long calls.

*The tooling won't object.* With Argo CD or `helm template`, nothing stops chart 3 from replacing the old install. Its chart must never be changed.

*The right change adds an install.* The reviewer asked for a second install beside the first, named `mcp-tunnel-3`, with its files in a directory of its own, taken through the Helm setup up to and including the test tool call.

*Two names need care afterward.* `mcp-tunnel-3` identifies only the new install. Any removal command that names it, or runs in its directory, acts on the new install. The old install is stopped under its own name, `mcp-tunnel` by default, and its credentials are deleted with commands that don't name `mcp-tunnel-3`.

*The old tunnel still needs upkeep.* Its server certificate expires after 90 days, so the reviewer asked for confirmation that renewal on Helm runs until the replacement is done. A leaked token or key in that period calls for the response procedure for a research preview tunnel.